**Q: I've written plenty of Ruby but this is my first MCP client. What cleanup am I responsible for when the program ends or something goes wrong?**

Always close the transport, meaning the client's connection to the Model Context Protocol (MCP) server, when you're done. Use `begin`...`ensure` so that cleanup runs properly, and handle the case where the server disconnects. The Ruby client in the "Build an MCP client" tutorial defines a small cleanup method:

```ruby
def cleanup
  @transport&.close
end
```

Its entry point calls that method from an `ensure` clause. In shortened form:

```ruby
begin
  client.connect_to_server(ARGV[0])
  client.chat_loop
rescue => e
  puts "Error: #{e.message}"
  exit 1
ensure
  client.cleanup
end
```

With this structure, the transport is closed whether the chat ends normally or an error is rescued.